A data scientist building a lung cell atlas has cell type labels for many of her cells. She sees two ways to train the label-aware integration model and wants the preferred one.

The scvi-tools integration reference `scrna_integration.md` in Anthropic's bio-research plugin recommends initializing scANVI, the semi-supervised model, from a trained scVI model, the unsupervised one:

```python
scvi.model.SCVI.setup_anndata(adata, layer="counts", batch_key="batch")
scvi_model = scvi.model.SCVI(adata, n_latent=30)
scvi_model.train(max_epochs=200)

scanvi_model = scvi.model.SCANVI.from_scvi_model(
    scvi_model,
    labels_key="cell_type",
    unlabeled_category="Unknown"
)

scanvi_model.train(max_epochs=50)
```

scVI is trained first, with `max_epochs=200`. `from_scvi_model` then creates scANVI from it, with `labels_key` naming the label column and `unlabeled_category="Unknown"` handling partially labeled data. The last call fine-tunes scANVI, which needs fewer epochs, so `max_epochs` is 50. The other route, training scANVI from scratch, is offered without the recommendation.